Separate workspaces in the Claude Console are a requirement for platforms that build a product on Claude and offer zero data retention (ZDR) on Covered Models to their eligible customers. The traffic of those eligible customers has to go through a workspace of its own, apart from the platform's other requests. Not every company can make this offer: extending ZDR on Covered Models to customers is available only to eligible platforms, under terms agreed with Anthropic. The workspace setup applies to Legacy ZDR.